# Anatomy of a custom browser driver for Claude

The browser use tool lets Claude navigate, read and interact with webpages. Anthropic's Python and TypeScript SDKs include a browser toolset class, currently in beta, that connects Claude to a real browser through a driver, which is the code that operates the browser. A developer can take a driver from a provider or write one, for example on top of Playwright.

A hand-written driver is a subclass of `BetaAbstractBrowserToolset20260801`. The individual browser operations, such as `navigate`, `screenshot` and `left_click`, are called members, and the subclass overrides those that its browser supports. Partial coverage is allowed, because the SDK sends every unimplemented member to the API as disabled. Should Claude call such a member regardless, the SDK answers with an error and the run goes on. Overriding `execute`, the method used for before and after hooks, changes this accounting: the SDK then counts every member as implemented.

Two things arrive at each member: the call context and a typed object holding that member's input. `BetaBrowserNavigateInput` is an example of such a type. Python code imports these types from `anthropic.types.beta`, and TypeScript code imports them from `@anthropic-ai/sdk/resources/beta`.

TypeScript adds two rules. The member named `type` is written `type_`. Members also have to be class methods, since the SDK looks for them on the prototype, and an arrow-function field does not qualify.

The value that a member returns decides what Claude reads. After a success, the result closes with a `browser_state` block, which the SDK builds from the driver's report of open tabs and recent changes. An error result has no such block.